A software agency built a trip-planning chatbot on Claude Haiku 5.5 using its own account. It saved full conversations, including the model's reasoning, and now it is handing the product to the client, who will run it under a different account. The plan is to copy the saved conversations over and continue them.

Claude Haiku 5.5 uses adaptive thinking, in which the model decides how much to think, and its thinking blocks carry a restriction. They work only in the account that produced them, or in an account linked to that one.

Before the handover, the agency needs to establish whether the client's account is linked to its own. If it is, the saved thinking blocks work there. If the two accounts are unlinked, the blocks generated under the agency's account will not work in the client's.